Minutes Conversation Memory, a plugin in the Claude marketplace, writes its output as structured plain markdown in the folder `~/meetings/`. Policy-aware local tools then expose those files to AI clients. The listing names Claude Desktop, Claude Code, Codex, Gemini CLI, Cursor, OpenCode and Pi, along with MCP-compatible clients in general. Reaching the files this way takes no proprietary SDK and no API key.